At the end of each week, a revenue operations analyst has to combine numbers from the CRM and the data warehouse into a report laid out the way executives like to read it. She would like to see an example of that job handed off without changing the layout.

Anthropic's on-demand webinar "How Anthropic's sales team run their week with Cowork" shows one. Among the Claude Cowork workflows in the session is a Friday forecast pulled from Salesforce and BigQuery, delivered in the format that leadership already expects. The format is addressed during setup: the webinar explains how to wire up connectors, context, and skills so that Claude knows the report formats a team's leadership expects. Salesforce and the data warehouse stay the system of record.